**Q: I've been telling my team that Claude's Microsoft 365 connector only reads things until we switch on sending and editing. Is that still right?**

You can't assume that. The connector's write tools, which let Claude change content for your members by doing things like sending email or editing files, may be active already. For Team and Enterprise organizations that first added the connector after November 9, 2026, they are on by default. An organization that added it before then may have some or all of the write tools turned on too, so the earlier date doesn't guarantee read-only behavior. Look at each tool's setting under **Organization settings > Connectors** to see which ones are on for you.